**How can I tell whether someone's Claude Enterprise spending cap was set just for them or inherited?**

Compare `source` with `scope` in the member's SpendSummary, the per-member row returned by the Claude Enterprise Admin API (public beta, Enterprise plans with usage credits enabled). `source` names the level of the hierarchy that the `amount` was resolved from. It equals `scope` when the member has a per-user override. This member inherits from a seat tier:

```json
"scope": { "type": "user", "user_id": "user_01AbCdEfGh" },
"source": { "type": "seat_tier", "seat_tier": "enterprise_standard" },
"spend_limit_id": "spl_01XyZaBcDeFgHiJkLmNoPq"
```

`spend_limit_id` identifies the SpendLimit that `source` resolved to. To inspect it, call `GET /v1/organizations/spend_limits/{spend_limit_id}` with a key holding the `read:spend_limits` scope.